**Q: `managed-mcp.json` server, `${VAR}` in env only, `isLocalDevMcpEnabled` is false. Blocked or not?**

It runs from Claude Desktop v3.1623.4 (2026-10-22). That release changed how two managed configuration settings, `isLocalDevMcpEnabled` set to `false` and `allowedPluginMcpServers`, treated local MCP servers defined in Claude Code's `managed-mcp.json`. A server that used a `${VAR}` variable only in its `env` values was allowed to run. A server with a variable in its command or its arguments was still stopped.

Two days earlier, v3.1623.0 (2026-10-20) had made `isLocalDevMcpEnabled: false` stop `managed-mcp.json` local servers that used `${VAR}`, so the position of the variable became the deciding factor in v3.1623.4. If your server is still stopped on that version, look for a variable in the command or arguments.